**Q: We're moving our app to a different Claude model. I assumed the text editor tool definition is identical everywhere, so I can keep it as is?**

Check it before you switch. The schema stub for the text editor tool, the small object with a `type` and a `name` that you include in Claude API requests, depends on which Claude model you are using. Both values can differ between models, including the `type`, which is a version string such as `text_editor_20250124` or `text_editor_20250728`.

The tool version strings for all model versions are listed at https://platform.claude.com/docs/en/agents-and-tools/tool-use/text-editor-tool. Look up your new model there and update the stub if its version differs from the one that you send now.